**Q: What kind of work is the Alpha Vantage MCP Server meant for? Is it overkill if I only want to check one stock?**

Checking one stock is within its intended use. According to its Claude marketplace listing, the Alpha Vantage MCP Server is built for portfolio analysis, valuation modeling, quantitative research and agentic workflows. The listing describes the range of tasks as running "from quick ticker lookups to multi-step financial analysis." Looking up a single ticker sits at the simple end of that range, and analysis carried out over several steps sits at the other end.